**Why old reasoning no longer fits behind a summary**

Claude produces each thinking block with the whole conversation in front of it. An application that pauses threshold compaction (Messages API beta, `compact-2026-01-12`) and rebuilds its messages as a summary plus the last few turns changes what comes before those blocks: the full history is gone and a `compaction` block stands there instead. If the thinking blocks are left in, the request can come back with a 400 error on models with preserved thinking. The test that the blocks fail is called the prefix check.